**The code connection in Claude Tag project tracking**

A code connection, such as GitHub, gives Claude Tag a way to check pull request and review state from a Slack channel. Claude Tag is Claude addressed as `@Claude` in Slack, and for project tracking in general this connection is optional. There is one exception: chasing code approvals, such as a pull request waiting on a reviewer, requires the channel to have the code connection.